An Owner at a comic book publisher has just generated a token, and the developer is about to save it in a scratch file to load it into Kubernetes. No file is needed.

When replacing the setup-created certificate authority (CA) of a Claude Enterprise MCP tunnel on Helm, the setup token, which an Owner creates under **Setup tokens**, goes into a Secret named `tunnel-setup`:

```bash
kubectl -n mcp-tunnel delete secret tunnel-setup --ignore-not-found
(
  printf 'Setup token: '; read -rs TOKEN; echo
  [ -n "$TOKEN" ] && printf %s "$TOKEN" |
    kubectl -n mcp-tunnel create secret generic tunnel-setup \
      --from-file=setup-token=/dev/stdin
)
```

The first line clears any earlier `tunnel-setup` Secret. The developer pastes the token at the prompt, `read -rs TOKEN` captures it, and the pipe hands it to `kubectl` as the `setup-token` key. Success prints `secret/tunnel-setup created`. An install with a different name uses that name in place of `mcp-tunnel`.